The Productive connector, according to its Claude marketplace listing, gives Claude secure access to a user's workspace in Productive, an agency management platform. The stated aim is that the user can get answers and get work done without switching tabs. The listing offers four sample uses: asking about open tasks, logging time against a project, checking where a budget stands, and drafting a page.